To let Claude see both venue bookings and florist stock, the developer of a wedding-planning app built a relay that merges two remote tool servers behind one address. The relay breaks whenever either vendor changes something.

It isn't needed. The MCP connector, in beta on the Messages API, can connect one request to several remote Model Context Protocol (MCP) servers. Each server gets a definition in `mcp_servers`, and each also gets its own `mcp_toolset` entry in `tools`, matched by name:

```json
{
  "mcp_servers": [
    {"type": "url", "url": "https://mcp.example1.com/sse", "name": "venues", "authorization_token": "TOKEN1"},
    {"type": "url", "url": "https://mcp.example2.com/sse", "name": "florist", "authorization_token": "TOKEN2"}
  ],
  "tools": [
    {"type": "mcp_toolset", "mcp_server_name": "venues"},
    {"type": "mcp_toolset", "mcp_server_name": "florist"}
  ]
}
```

Two servers mean two toolsets. The request carries a single MCP beta header that the platform accepts, for example `mcp-client-2026-11-21`, however many servers it lists.